Two contracts and forty contracts should be handled differently by the same Claude Managed Agents (beta) reviewer. For one or two, the agent reads them itself. For more than a few, it starts a workflow run, where many agents read in parallel in the background and the findings are combined. That threshold is written into the agent's `system` prompt, for example: "When you're asked to review more than a few contracts, start a workflow run that reads them in parallel and combines the findings." Workflows must also be enabled on the `multiagent_20261001` type, which Amazon Bedrock does not offer.